**I thought connecting an MCP server to a Managed Agents agent could only be done in code. Is the Claude Console any help there?**

The Console handles it. Its visual agent builder for Claude Managed Agents (beta) has an MCP servers field among the parts of the agent definition. You add a remote MCP server by entering its URL, and you authenticate the agent so that it can take action on your behalf. While you do this, the Console displays the equivalent API request, so the configuration can still be copied into code later. MCP tools appear in the separate Tools field of the builder, next to the pre-built agent toolset.